An office administrator at an architecture studio configures the Microsoft 365 connection in Claude Desktop. An executive assistant asked whether the connection could also be given permission to read mailbox settings, and the administrator needed to know whether that permission could be listed in the configuration at all.

From Claude Desktop v1.15962.0 (2026-06-25) it could, on third-party (3P) deployments such as the studio's. That release updated the `scope` field of the Microsoft 365 built-in connector, the field that holds the connector's permission scopes, to accept this value:

```
MailboxSettings.Read
```

The administrator confirmed that the studio's computers ran v1.15962.0 or later, since that version brought the change, and then added `MailboxSettings.Read` to the connector's `scope` field with that exact spelling.